**Q: I review junior analysts' comps all week. Which formula errors does Anthropic's comps-analysis skill tell Claude to steer clear of?**

Four of the common mistakes listed in the comps-analysis skill, from Anthropic's financial-services repository, concern calculations in a comparable company analysis. The first is mixing market cap and enterprise value (market cap adjusted for net debt or cash) in formulas. The second is using different time periods for numerator and denominator, such as LTM (last twelve months) against quarterly. The third is hardcoding numbers into formulas where cell references belong. The fourth is calculating averages of percentages incorrectly, where the skill says the median should be used.